**Is `DISABLE_AUTOUPDATER` enough for Claude Code on network home directories?**

*I set it for everyone, so nothing can swap the binary out from under us, I think?*

It still leaves a gap: with only `DISABLE_AUTOUPDATER` set, users can run `claude update` and `claude install` themselves. For Claude Code installed on shared network storage, set `DISABLE_UPDATES` and deliver new versions through your own tooling. Leaving Claude Code's updates on is risky there because an auto-update of an npm installation on one machine upgrades in place and removes the binary that sessions on other machines are running. Those sessions crash once their executable can no longer be read.